**Finding a working Claude plugin to learn from**

Most Claude plugins consist only of Markdown and JSON, so they need no build step, and reading a real one shows how the files fit together. A small example with four skills, an `.mcp.json` and a brief manifest is the `productivity` plugin. It sits among the role plugins from Anthropic's directory, which Anthropic keeps on GitHub in the `knowledge-work-plugins` repository (github.com/anthropics/knowledge-work-plugins). Reuse the way such a plugin is organized, and write your own content inside it.